**Which setting delivers something a reviewer can open?**

A reviewer looking for readable records from an Enterprise Frontier Safeguards workspace (Claude Platform, beta) needs Transcripts and Safety Cases, and their destination is set under **Safety Case and Transcript storage**. The workspace's other storage setting won't help that reviewer. It receives prompts, responses, and model reasoning encrypted in a format that belongs to Anthropic, which the customer's team can't read even as the bucket's owner. That encrypted material is called Sealed Safety Data, and its setting is **Sealed Safety Data storage**.